**`slack_channels.delete` in the Python SDK**

In the Anthropic Python SDK, `client.beta.organization.claude_tag.slack_channels.delete` removes a Slack channel from Claude Tag. It takes the channel's `slch_` ID, and the returned object's `slack_channel_id` holds the ID of the removed channel. The method is part of the Claude Tag API, in beta for Claude Enterprise organizations, and this example needs an Enterprise Admin API key in `ANTHROPIC_API_KEY`.

```python
import anthropic

client = anthropic.Anthropic()

deleted = client.beta.organization.claude_tag.slack_channels.delete(
    "slch_011CZkZmRt4vNq8sHbYw2KdX"
)

print(deleted.slack_channel_id)
```